Someone on an HR team running AI training for a large workforce hears a skeptic say that small time savings for ordinary employees aren't worth the trouble; only dramatic automation counts.

Andy Fang, DoorDash's co-founder and CTO, gave a reason to value modest gains when he spoke on Office Hours with Boris Cherny. If DoorDash could get everybody to be "even 10% more productive with this stuff, that's huge, at a company of our scale," he said. For that reason he sees value in raising the floor, meaning lifting the productivity of the average employee. He paired this with a caveat: in knowledge work there is still a lot of exploration to be done around domain-specific workflows. The 10% figure was a hypothetical he used to make the point, not a measured DoorDash result, and it rests on the company's size.